# Briefing for Team Plan Owners: The Claude Duet Rollout

**Subject.** Claude Duet, Anthropic's proactive agent, which picks up tasks from connected tools without waiting to be asked.

**Dates.**

| Date | Event |
|---|---|
| December 10, 2026 | Claude Duet left research preview, and a new version rolled out. |
| December 17, 2026 | The date Anthropic's December 10 announcement set for Claude Duet to turn on for Team plans. |

**The owner's decision.** An owner of a Team plan can let the December 17 date stand, turn Claude Duet on earlier, or keep it off.

**Who is covered.** Team subscribers have access alongside Pro, Max, and Ultra subscribers, on the web, Mac, Android, and iOS. Three regions are exceptions: the UK, Switzerland, and the EEA (European Economic Area). As of December 10, 2026, Anthropic said it was working to add support in those places.

**What Anthropic says is different.** By the company's account, what it learned shaped the December 10 version in four ways. Claude Duet completes more of the work and interrupts its user less often. It also has deeper integration with other Claude products, and it shows the user more of what it is doing.

**A caution to weigh.** Anthropic describes Claude Duet as built to check with the user ahead of important actions, such as making a purchase or sending an email. The company also states that it "won’t always ask first," and gives running a task that the user has scheduled as an example. An owner should therefore not assume that every action waits for the user's approval.